**Same repair, three deployments: risk detection database fixes for self-hosted Managed Agents**

A self-hosted Claude Managed Agents server needs new database tables before risk detection, the feature that checks agent sessions and flags risky ones, appears in its console. Two things can go wrong with those tables, and the startup log separates them. The text `the database has not applied` calls for another run of the migration. The text `lacks privileges` or `could not be checked` says that the database role the servers use needs privileges on the new tables. A third line, `risk_detection.serve stays off`, isn't about the database: the server is set up for several tenants or to reject calls with no workspace.

Read the log before any restart.

```bash
# Kubernetes
kubectl -n cma-server logs -l anthropic.com/role=server --tail=-1 --prefix

# Docker Compose
docker compose logs migrate cma-server
```

| How you run the server | Rerun the migration | Grant privileges |
| --- | --- | --- |
| Kubernetes | Apply the change, which runs the migration. | Put the role's name in `migrate.grantTo` in the values file, and apply the change. |
| Docker Compose | Run `docker compose up -d`, then `docker compose restart cma-server`. | Use the last row if you run the migration command yourself. |
| You run `cma-server migrate` | Run the command, and restart the servers. | Set `CMA_STORE__MIGRATE_GRANT_TO` to the servers' role, run the command as the role that owns the tables, and restart the servers. |

Two roles appear in the last row. The variable names the role that receives privileges, while the command runs as the owner of the tables.

The Docker Compose row carries a warning. The terminal that runs `docker compose up` must have no `ANTHROPIC_`, `CMA_`, `SSL_CERT_`, or proxy variables set, and the command must use the `COMPOSE_FILE` value or `-f` options that the stack was started with.